# Migration guide: moving a homegrown runner to the Claude eval report format

Teams that already test a Claude app with a CSV-writing script can adapt it to the layout used by the `/claude-api build-eval` workflow. The table maps common CSV columns to their new homes in `results.jsonl`, where each case is one JSON object.

| Old column | New location |
|---|---|
| case number | `prompt_id` |
| prompt excerpt | `prompt`, now the full text |
| category | `tags[0]` |
| difficulty, language, user segment | later `tags` entries |
| dataset row ID, raw annotator notes | `meta` |
| precision, recall, specificity | one `grade` dict |
| dollars spent | removed |

**Add what the CSV lacked.** A row also needs `stop_reason`, `status`, `model` and the side-channel metrics you chose to track.

**Split labels by purpose.** `tags[0]` groups cases and titles their section in the eval table. Remaining tags display as chips next to the prompt in the eval and transcript views. Anything in `meta` is preserved without being rendered.

**Merge score columns.** With more than one quality metric, `grade` has to be a dict such as `{"precision": 1.0, "recall": 1.0, "specificity": 0.0}`, with all ids present on all cases. The report adapter looks nowhere else for scores, and a lone bool or number turns each metric column into dashes.

**Delete the cost math.** `cost_usd` is derived from `model` × `usage`, so no outdated rate survives a model change. If a model does the grading, write `judge_model` and `judge_usage` too, or up to half the true spend goes unseen.

**Unbundle tool logs.** In `traces/<id>_rep<k>.json`, each call becomes its own `{role: "tool_call", name, content}` entry holding pretty-printed arguments, and each result becomes `{role: "tool_result", content}`. Extended thinking moves to the optional `thinking` field of the assistant or `tool_call` turn it preceded.